**Q: We never set `disableSideloadFlags`. Which plugins' files can Claude read outside our allowed folders? Different over SSH?**

It is different over SSH. In a local Claude Desktop Code session with `disableSideloadFlags` unset or `false`, Claude's Read, Grep, and Glob tools can read install folders outside `allowedWorkspaceFolders` for:

* Plugins and skills that Claude Desktop delivers
* Plugins that users install from marketplaces
* Plugins that the Claude Code managed settings on the device turn on

In a session over SSH, those tools can read the folders of plugins that Claude Desktop copies to the host.

Claude's Write and Edit tools remain refused in all of these folders. Plugins turned on by a Claude Code managed-settings file need Claude Desktop 4.23118.0, and those turned on by a macOS configuration profile or `HKLM` registry policy need 5.1231.0.